**Q: A colleague mentioned Desert Rose from the theme-factory skill and I pictured something bold and loud. Is that how it's described? What about the ones listed around it?**

Desert Rose is described as the gentler kind of look: "Soft and sophisticated dusty tones". The word "bold" belongs to Tech Innovation, which Anthropic's theme-factory skill, in the anthropics/skills repository, calls a "Bold and modern tech aesthetic". Three more themes make up the second half of the skill's list of 10. Arctic Frost is a "Cool and crisp winter-inspired theme", Botanical Garden has "Fresh and organic garden colors", and Midnight Galaxy has "Dramatic and cosmic deep tones".